**Pre-launch checklist: an overnight Claude Managed Agents job in Python**

A team plans to let a coding agent work on local code overnight while everyone is away. The agent is defined with the `anthropic` Python SDK:

```python
agent = client.beta.agents.create(
    name="Coding Assistant",
    model="claude-opus-5-6",
    tools=[
        {
            "type": "agent_toolset_20260401",
            "default_config": {"enabled": True, "permission_policy": {"type": "auto"}},
            "configs": [
                {"name": "web_fetch", "enabled": False},
                {"name": "web_search", "enabled": False},
            ],
        },
    ],
)
```

This minimal definition turns on the built-in toolset, `agent_toolset_20260401`, selects the `auto` permission policy, and disables both web tools. Check the following before the first run.

1. **The web tools match the job.** Each entry in `configs` names one tool and switches it with `enabled`. Set `enabled` to `True` for `web_fetch` or `web_search` only if the job, as described, needs the web. This job does not, so both remain off. They would also remain off for an open-ended or general-purpose assignment.

2. **Something answers paused calls.** With `"permission_policy": {"type": "auto"}`, a tool call can stop and wait for approval. The reply comes from the application's loop over the session's event stream.

3. **The unattended answer is `deny`.** Nobody watches this run, so a paused call gets `deny`. Reject any handler that replies `allow` to every paused call.

4. **The morning reviewer can find the trace.** Log the session's trace address when the session starts: `https://platform.claude.com/workspaces/default/agents/sessions/{session.id}`. The `default` segment is correct only for an API key in the Default workspace. For a key in any other workspace, put that workspace's ID in its place.